After a sprint review, a freelance developer has a list of chores: open a ticket for a new defect, hand another to a colleague, connect two related tickets, leave a note, and record the three hours he spent debugging. His client uses YouTrack.

The YouTrack plugin for Claude covers each of these. For new work it offers `create_issue` and `create_draft_issue`, and `update_issue` changes an existing issue. Reassigning goes through `change_issue_assignee`, connecting issues through `link_issues`, and leaving a note through `add_issue_comment`. Tags are handled by `manage_issue_tags`. Recording time has its own tool, `log_work`.

So the developer can ask Claude to file the defect, reassign and link the tickets, post the comment and log his hours. For the connection to work, the plugin requires automatic OAuth client registration in YouTrack.